The key that a bike-sharing app uses to send rider questions to Claude is already in the team's hands, so a developer wonders whether it can also drive a script that administers the company's Claude setup. The company has a Claude Console organization for building with the Claude API and a Claude Enterprise organization for staff who use claude.ai.

That existing key is a Developer API key, whose role is calling Claude in one workspace or several. A program that manages an organization uses a different credential: Admin API keys and tokens, which exist for either kind of organization.

On the Claude Console side, a Console Admin API key manages the whole organization, and only admins create one. On the Claude Enterprise side, an Enterprise Admin API key manages the organization through the APIs that its scopes cover.